**Q: Profiling my Claude workload before a cost search sounds like a second eval bill. How much new spend does it really need?**

Very little. The profiling step, called the round-0 diagnostic, reads three signals before you test any new combination of model tier and effort level. Two come from data you already have. You ran your baseline several times to establish the noise bar (how much scores vary between repeats), and those transcripts give you output-token share and turns per task.

Only the third signal, effort sensitivity, needs new runs. It costs one or two cheap cells, where a cell is one model and effort configuration run on your eval. Run them on the *old* Claude model, the one you are migrating from, at a different effort than the baseline used.